**Program lookup in Claude Code on Windows**

Claude Desktop v4.23118.1 (2026-11-09), which bundled Claude Code 2.1.321, changed how Claude Code on Windows locates the programs it starts itself, such as git. It stopped finding them through network (UNC) PATH entries, through relative PATH entries, or behind a link to a network share. On a PC where Git could be found only by one of those routes, sessions used PowerShell instead of Git Bash.